Creating, listing and deleting tables of contents each has a named tool in one Claude marketplace listing: `create_table_of_contents`, `list_table_of_contents` and `delete_table_of_contents`. Getting and updating a document are covered by a separate pair, `get_document` and `update_document`. The listing that holds these five tools says users can work with APIs and documentation through natural conversation, and its name is Swagger.